**Bound `cmd+k` in Claude Code and nothing happens. I assumed the Command key works like any other modifier?**

It doesn't, and your terminal is the likely cause. Claude Code can detect the `cmd` modifier, along with its aliases `command`, `super` and `win`, only when the terminal reports the Super modifier. Terminals that support the Kitty keyboard protocol or xterm's `modifyOtherKeys` mode are examples of ones that do. Most terminals never send it, so Claude Code has nothing to match against your binding.

For a shortcut that should work everywhere, build it on `ctrl` or `meta` in `~/.claude/keybindings.json`. The `meta` name means Option on macOS and Alt on Windows and Linux, so `meta+k` is a portable replacement for `cmd+k`.